**How to load hookify and manage its rules**

Hookify is a Claude Code plugin from Anthropic's claude-plugins-official repository. Each of its rules is a `.local.md` markdown file with YAML frontmatter, so most management tasks are file edits.

1. **Get the plugin.** Hookify is part of the Claude Code Marketplace and should be auto-discovered once the marketplace is installed. For manual testing, load it from its directory:

   ```bash
   cc --plugin-dir /path/to/hookify
   ```

2. **See which rules exist.** This command shows all of them:

   ```
   /hookify:list
   ```

3. **Pause a rule.** Open its `.local.md` file and set `enabled: false`. The file stays in place, so the change is temporary.

4. **Turn it back on.** Change the same line to `enabled: true`. An interactive tool handles both directions without editing by hand:

   ```
   /hookify:configure
   ```

5. **Remove a rule.** Deleting the file deletes the rule:

   ```bash
   rm .claude/hookify.my-rule.local.md
   ```

6. **Check a rule that stays silent.** Rules should work immediately, and no restart is needed. When one does not trigger, the hookify README advises confirming that the file sits in the `.claude/` directory of the project root, not in the plugin directory. It then suggests verifying that the frontmatter reads `enabled: true`, testing the regex pattern separately, and running `/hookify:list` to see whether the rule is loaded.

Steps 1 and 6 involve two different locations. The path given to `--plugin-dir` points at the plugin itself, while rule files belong to the project, in its own `.claude/` directory.